Access Transparency documents access; it is not a permission control. Enabling it causes human views of covered content by Anthropic personnel to be recorded in the Compliance API Activity Feed, yet it neither grants those personnel new access nor takes any away. The permitted purposes for access come from the customer's agreement with Anthropic and from the Usage Policies (https://www.anthropic.com/legal/aup). Those purposes are identical with the feature enabled and without it.